Kwame's export of his university's Plugin collections always stops at exactly 20 rows, though he knows staff have set up many more.

He is seeing the first page of List Plugin Marketplaces, `GET /v1/organizations/plugin_marketplaces` in the Claude API. The response has a `data` array of `plugin_marketplace` objects (the marketplaces Plugins live in) and a `next_page` token, which is a string or null. The `limit` query parameter sets items per page; it defaults to 20 and ranges from 1 to 1000. To fetch the following page, he passes the `next_page` token as `page`, which has a maximum length of 2048.

```bash
curl "https://api.anthropic.com/v1/organizations/plugin_marketplaces?limit=1000&page=page_MjAyNi0wOS0xNlQxNDowNTowOVo" \
    -H 'anthropic-version: 2026-10-21' \
    -H "Authorization: Bearer $ANTHROPIC_API_KEY"
```

The endpoint is part of the Plugins API, available only to Claude Enterprise organizations without HIPAA readiness enabled.